The consolidated dataset in the claude-for-manufacturing plugin is authoritative for the join, meaning the matching of records across plant systems. Its contract calls it the only place where sources are matched on the six keys, normalized through the documented ladder, and their failures classified into the eight mismatch classes. Any question about which records go together is answered there and nowhere else. Returning to a raw export for such a question reproduces the join by hand, which is the manual work `data-consolidate` exists to end.